**How long will a normal Claude request hang in PHP before it gives up? I want to shorten it. Is the setting in milliseconds?**

It's in seconds. In the Anthropic PHP SDK, a non-streaming request times out after 10 minutes by default, and the `timeout` request option changes that. You can set it on the client for all requests or on an individual call:

```php
use Anthropic\Messages\Model;
use Anthropic\RequestOptions;

// All requests: 20 seconds
$client = new Client(requestOptions: RequestOptions::with(timeout: 20));

// One request: 60 seconds
$result = $client->messages->create(
    maxTokens: 1024,
    messages: [['role' => 'user', 'content' => 'Hello, Claude']],
    model: Model::CLAUDE_OPUS_5_6,
    requestOptions: RequestOptions::with(timeout: 60),
);
```

Timeouts are also among the errors that the SDK retries by default.